A listener that was registered too late, or one that detached unexpectedly, is the likely explanation when a Zoom Contact Center integration on Android is missing events. Those are the two causes to check for that symptom before moving on to deep debugging. The pairing is set out in the fast decision tree of the Contact Center Android runbook, a file in the Zoom plugin within Anthropic's knowledge-work-plugins repository.